**Why a silent-step counter can be wrong**

An accurate count of a Claude agent's silent steps depends on seeing its progress updates. A Python loop that tests `block.thinking` for text never finds any if all `thinking` blocks are empty, so its tally is off. Empty blocks are what the Claude API returns when thinking `display` is `"omitted"`. For the beta pattern of reminding a quiet agent, the setting to use is `thinking={"type": "adaptive", "display": "updates"}`, sent with the beta header `thinking-display-updates-2026-08-18`.